Subtitle translations for a film festival matter enough that the developer sets effort to `max` on Claude Opus 5. The request still has thinking off from an earlier test, and the Claude API returns a 400 `invalid_request_error`:

```text
output_config.effort '{level}' is not supported when thinking is disabled on this model. Use effort 'high' or below, or enable thinking.
```

The error arises on Claude Opus 5, Claude Sonnet 5.5 and Claude Haiku 5.5 when `xhigh` or `max` effort meets thinking off. She has to decide which setting to give up. To keep thinking off, she drops the effort:

```json
"thinking": {"type": "disabled"},
"output_config": {"effort": "high"}
```

Otherwise she turns on adaptive thinking, by omitting `thinking` or sending this:

```json
"thinking": {"type": "adaptive"}
```

If the app later adds tools, note that Claude Opus 5 with thinking off can write a tool call into its text, where it never runs.